Two things show that the practice is complete: the habit checklist has been answered for a single channel, and the message that starts work on the first missing habit has been posted to Claude there. Closing every gap is not part of that outcome. These are the intended results of the lesson on reviewing your team's habits in the "Introduction to Claude Tag" course on Claude Academy.